**Design note: three automatic Claude Code behaviors and their opt-outs**

Claude Code reacts to certain signals from its surroundings without being asked. Each reaction below has a specific trigger and an environment variable that disables it when set to `1`.

| Signal | Variable | Minimum version |
|---|---|---|
| Wrong content type from Amazon Bedrock | `CLAUDE_CODE_DISABLE_BEDROCK_CONTENT_TYPE_GUARD` | v2.1.208 |
| No content type from Amazon Bedrock | `CLAUDE_CODE_DISABLE_BEDROCK_CONTENT_TYPE_DEFAULT` | v2.1.239 |
| Critical memory pressure | `CLAUDE_CODE_DISABLE_BG_SHELL_PRESSURE_REAP` | v2.1.193 |

A wrong content type is treated as a failure. If a Bedrock streaming response arrives with anything other than `application/vnd.amazon.eventstream`, the request ends in an error naming the type, which indicates a gateway or proxy transforming the response. The guard variable skips the check, but the better remedy is a gateway configured to pass the `Content-Type` header and body through unmodified.

An absent content type is treated more leniently. With a missing or empty header, Claude Code supposes that a gateway dropped it and changed nothing else, so it decodes Bedrock's binary event stream and streaming continues. Disabling this default makes Claude Code parse the header-less body as server-sent events, which is correct only for a gateway that also re-emits the stream in that format.

Memory pressure needs two conditions before Claude Code acts: the operating system reports critical pressure, and the session has been idle for 30 minutes with neither a turn nor a subagent running. Claude Code then terminates background shell commands on macOS and Linux, unless the reap variable is set. On Windows the variable has no effect, since that platform supplies no memory-pressure signal.